**Managing profiles in one place and calling Claude in another**

A user profile is a record for one end customer, and its ID attributes Claude requests to that customer. On Amazon Bedrock, Claude Models on Google Cloud (Google managed) and Microsoft Foundry, the profiles don't live on the cloud platform. They are created in an Anthropic organization on another platform, usually the Claude API.

Two sets of credentials are therefore in play. The Anthropic organization's credentials have one job, which is managing user profiles. Requests to Claude continue to authenticate with the cloud platform's own credentials.

For Amazon Bedrock, the organization is one on the Claude API, with Claude Platform on AWS as the alternative. A profile also has an access type, `application` or `passthrough`. Amazon Bedrock and Claude Models on Google Cloud (Google managed) work with either value.

A company that also serves end customers on the Claude API has a clear choice of organization: the one that serves those customers there should create every profile. Each customer then keeps one profile and one ID across the Claude API and the three cloud platforms. Opening a fresh organization per platform is the wrong approach, and so is using a separate organization that exists for the company's own usage.

The choice is hard to reverse, because a company can't unlink a cloud account or project by itself once it has linked it to an organization. Tooling doesn't make the decision either. The `/claude-api user-profiles` subcommand in Claude Code writes code that puts each user profile ID where the platform expects it, but it leaves the linking of accounts, projects and organizations to the developer.